When a trial's results are examined before it ends, someone has to run the analysis while investigators and the sponsor stay blinded. That role goes to the Data and Safety Monitoring Board (DSMB), whose recommendation is to continue, modify or terminate. The protocol also says why each look happens (efficacy, futility or safety), when it falls (by enrollment percentage, months or events) and the number of looks. These items make up the planned-interim branch of Section 9.4.6 in the Step 4 reference of the clinical-trial-protocol skill, published in Anthropic's anthropics/healthcare repository.